**Why Opus 4.8 can run at `medium` in Claude Code**

Opus 4.8 defaults to `high` effort, yet a Claude Code session may be running it at `medium`. That occurs when the session started on Opus 5.5 at its default `medium` and a safety flag switched it to Opus 4.8, because the flagged request's level carries over. Resuming the session later, selecting a model in `/model`, or choosing an effort level ends the carryover, and a level set for just one turn doesn't extend to later turns. The switch itself is automatic model fallback.